An agent may have MCP server endpoints configured on it that do not appear in a cloud environment's `allowed_hosts`, the list of domains the container can reach. Under `limited` networking in the beta Claude API, outbound access to those endpoints beyond the list is off unless the request enables it. The switch is the boolean `allow_mcp_servers`, which defaults to `false` and is passed inside `networking` on `POST /v1/environments`.

```json
{
  "name": "mcp-enabled",
  "config": {
    "type": "cloud",
    "networking": {"type": "limited", "allow_mcp_servers": true}
  }
}
```